# Briefing: permission and sandbox changes in Claude Code 2.1.235 and 2.1.236

This briefing covers the changes that Anthropic's changelog lists for how Claude Code, its agentic coding tool, controls file access and command approval.

**Permission dialogs (2.1.235).** A permission dialog asks the user to grant an action and can offer a "don't ask again" option. The display text and the "don't ask again" options were changed so that they always match what a grant would cover. When the contents cannot be fully displayed, "don't ask again" is withheld.

**macOS sandbox (2.1.236).** A wildcard read-deny rule is a pattern that blocks reads of matching paths, for example `**/.env`. On macOS, such rules gained three properties:

- They take precedence inside allowed read regions.
- They cover the contents of directories that they match.
- They can't be bypassed by renaming the denied file.

**Auto mode reviews (2.1.236).** Auto mode is a permission mode in which commands are reviewed with a classifier. While it is active, allow rules for the `Monitor` tool are set aside, so Monitor commands get the same review as Bash commands. Its git status check was also hardened: a repository that sets `status.showUntrackedFiles=no` can no longer fool the check into reporting a clean tree.

**Classifier defaults (2.1.236).** On Bedrock, Vertex AI and Foundry, and when telemetry is disabled, the auto mode classifier was switched to the same defaults that it uses on the Claude API. Those defaults include severity-scored classification.